**A hand-written loop over uploaded files stops compiling**

Fatima's inventory tool walks through every file her team uploaded to Claude Platform. Her C# loop checked `HasMore`, copied `LastID` into `AfterID` and requested the next batch. After an upgrade, those properties were missing.

Version 12.44.0 (2026-08-27) of the Anthropic C# SDK changed pagination in the beta Files service. `client.Beta.Files.List()` began returning a `FileListPage` over a `FileListPageResponse` with `Data` and `NextPage`, and `FileListParams` began paginating with `Page` / `Ids`. The earlier design used `Data`, `HasMore`, `FirstID` and `LastID` with `BeforeID` / `AfterID`.

Fatima can rewrite her loop around `NextPage` and `Page`, or switch to `Paginate()`, which the release left unchanged. Loops over Skills need attention too, because `SkillListPageResponse` and `VersionListPageResponse` dropped `HasMore` in the same version.